Elena, a head of people, receives survey readouts from six HR business partners (HRBPs), and no two look alike. One division surveys in Lattice, another in CultureAmp, and a small office uses a Google Form. She has tried emailing a template around, with mixed results.

Sharing a customized skill in Claude Cowork addresses this. The `/org-planning` skill from the Human Resources plugin is a starting point. Once Elena has edited it with her feedback, it carries her anonymization rules, her segment thresholds and her action-plan format.

She shares that customized `/org-planning` with her teammates, and HRBPs across the organization then produce the same shape of brief. Leaders see consistent readouts whether the survey ran in Lattice, CultureAmp or a Google Form.